**`top_k`, `top_p` and `temperature` on Claude 4.5 and 4.6 models**

`top_k` takes 0 or more on Claude Opus 4.6, Sonnet 4.6, Opus 4.5 and Haiku 4.5 when thinking is off, and it is not accepted when thinking is on. `top_p` spans 0–1 without thinking and 0.95–1 with it. `temperature` spans 0–1 without thinking and must be 1 with it. These ranges belong to Claude API version `2023-06-01`, and any other value returns a 400 error.